An OAuth 2.1 Authorization Server that wants clients to be able to request refresh tokens explicitly can borrow a convention that OpenID Connect (OIDC) introduced. That convention is a scope named `offline_access`. According to SEP-2207, a Model Context Protocol (MCP) proposal dated 2026-02-04, adopting it is open to any OAuth 2.1 Authorization Server, even though OIDC is where it originated. Since the proposal is a finalized historical record, the MCP specification in force and its changelog take precedence over it.